Omar handles onboarding at an accounting practice. He saw on the install screen that Claude can look at members' email addresses, so he told new staff that their Claude accounts would be matched to Slack automatically. Several now report that nothing is linked.

The scope he saw is `users:read.email`, requested by the Claude app for Claude Tag. It lets Claude read a member's Slack profile email, and Claude uses it for checks such as the email domain when a member connects their Claude account. The scope does not connect accounts. Each member still runs the Connect step in Slack. Omar's onboarding checklist should include that step for every person who wants to link a Claude account.